# How to Prepare a Zoom RTMS Bot

This checklist follows the RTMS bot guide in the partner-built Zoom plugin from Anthropic's anthropics/knowledge-work-plugins repository. RTMS (Real-Time Media Streams) lets an invisible bot subscribe to a Zoom meeting's media over WebSockets.

1. **Enable RTMS on your Zoom app.** The app must have RTMS features turned on.

2. **Expose a webhook endpoint.** It has to use HTTPS and be publicly accessible. Subscribe to the `meeting.rtms_started` and `meeting.rtms_stopped` events. Zoom hands over the signaling and media WebSocket URLs in `meeting.rtms_started`; the bot cannot poll for them, and without that webhook RTMS is unavailable.

3. **Decide how RTMS will start.** You can call `POST /meetings/{meetingId}/rtms` through the REST API, or start RTMS manually from the Zoom client and skip the call. The guide lists the scopes as `meeting:read:admin` and `meeting:write:admin` (if triggering via API).

4. **Pick a connection layer.** Use the RTMS SDK or write a native WebSocket implementation.

5. **Draw on the three skills the guide lists.** The **webhooks** skill receives the `meeting.rtms_started` event, **rtms** handles the WebSocket connection and media processing, and **zoom-rest-api** triggers the start, which is optional given the manual route.

6. **Move retry settings into environment variables for production,** as the guide recommends. Its `loadConfig()` function reads each one with the pattern `parseInt(process.env.NAME) || default`. The variables are `RTMS_CONNECTION_TIMEOUT_MS`, `RTMS_CONNECTION_MAX_ATTEMPTS`, `RTMS_CONNECTION_RETRY_DELAY_MS`, `RTMS_RECONNECT_MAX_ATTEMPTS`, `RTMS_RECONNECT_BASE_DELAY_MS`, `RTMS_KEEPALIVE_INTERVAL_MS`, `RTMS_KEEPALIVE_TIMEOUT_MS` and `RTMS_WEBHOOK_WAIT_TIMEOUT_MS`.